At the end of each quarter, Alberto, who manages a few rental properties on his own, builds a spreadsheet of income and repairs, writes a report from it, and turns the report into slides for the owners. He has been doing it one prompt at a time, sitting at the screen and nudging each step along.

The Claude Ultra plan includes support for longer, multi-step tasks. A subscriber can hand Claude work like reports, spreadsheets, and presentations, and Claude keeps going in the background. Alberto can give over the quarterly job instead of steering each piece, and turn to tenant calls while the work continues.

Ultra is a paid plan for individual consumers and includes 10 times the Pro plan's usage every week. It still has a weekly usage limit across all models and a separate weekly limit for Fable.